# Design note: why a Claude Code plugin uninstall can stop short

Uninstalling a plugin in Claude Code touches two things: the plugin's entry in `enabledPlugins`, the settings key that switches plugins on, and the options, secrets and data the plugin has saved. Claude Code handles the entry first and then verifies the result by reading that scope's settings files back.

The check guards against one bad outcome. If the saved data were deleted while some settings entry could still switch the plugin on, that data would be lost. So when the plugin is still on, or a file that could enable it can't be read or checked, the uninstall halts with `"<plugin>" was not uninstalled:`. The plugin remains installed and nothing it saved is removed. This applies to both `claude plugin uninstall` and **Uninstall** in the `/plugin` **Installed** tab.

The middle of the message gives the file and one of four causes:

- `it is still switched on in <file>, although the settings change reported no error`
- `it is still switched on in <file>, and the settings change failed (<error>)`
- `<file> is there and could not be read`, for example because it isn't valid JSON
- `<file> (not read: it is on a network path or is a link to one, or could not be checked)`, where the project or local settings file, or its `.claude` folder, is a link leading to a network location, or the path couldn't be examined

On the command line the exit code is 1, and `--json` output carries `failureCode: "settings_still_on"`. To recover, repair or replace the named file, or take the plugin out of `enabledPlugins` there yourself, and run the uninstall again.